**Q: I've been calling /v1/organizations/analytics/usage_report with raw HTTP. Does Anthropic's Go SDK wrap it, or do I keep hand-rolling requests?**

The Anthropic Go SDK wraps it as a beta method, `client.Beta.Organization.Analytics.UsageReport.List`. That method sends GET /v1/organizations/analytics/usage_report, accepts a context and a query of type `anthropic.BetaOrganizationAnalyticsUsageReportListParams`, and returns `*pagination.ReportPageCursor[anthropic.BetaAnalyticsUsageReportTimeBucket]` with an error.

```go
// query is an anthropic.BetaOrganizationAnalyticsUsageReportListParams
report, err := client.Beta.Organization.Analytics.UsageReport.List(ctx, query)
```

Choose `UsageReport` rather than `Usage` when you migrate. `client.Beta.Organization.Analytics.Usage.List` targets a different path, GET /v1/organizations/analytics/usage, and its pages hold `anthropic.BetaAnalyticsUsageItem` values instead of `anthropic.BetaAnalyticsUsageReportTimeBucket` values.